**Q: My local MCP server rejects any file path containing two dots. That covers people escaping the folder, right?**

It doesn't. The security reference of the `build-mcpb` skill, in Anthropic's `mcp-server-dev` plugin, warns against relying only on `String.includes("..")`, because that check misses encoded and symlink-based escapes.

The attack is called path traversal: a path supplied to a tool leads outside the directory the tool was meant to stay in. The reference calls it "The #1 bug in local MCP servers." Its rule is that whenever you take a path parameter and join it to a root directory, you resolve the result and then check containment, meaning you confirm that the resolved path still lies inside the root.